Deleting an External Storage and registering the bucket again is how you change a `provider_config` field, provided no workspace uses the bucket yet. An External Storage is Anthropic's record of a bucket for customer-owned storage in Enterprise Frontier Safeguards (beta). On Google Cloud, this procedure corrects a wrong `project_number`, `bucket_name` or `region` given during Admin API registration.